**Minimal Python for resuming a paused web search turn?**

With the Anthropic Python SDK, check for the `pause_turn` stop reason, which the Claude API might return when its server-side tool loop runs long. Then resend your user message plus the paused content as an assistant message, with identical `tools`:

```python
client = anthropic.Anthropic()
user_message = {"role": "user", "content": "Search for recent research on solid-state batteries"}
tools = [{"type": "web_search_20250305", "name": "web_search", "max_uses": 10}]

response = client.messages.create(
    model="claude-opus-5-6",
    max_tokens=4096,
    messages=[user_message],
    tools=tools,
)

if response.stop_reason == "pause_turn":
    continuation = client.messages.create(
        model="claude-opus-5-6",
        max_tokens=4096,
        messages=[user_message, {"role": "assistant", "content": response.content}],
        tools=tools,
    )
```

Pass `response.content` through unmodified. This snippet covers a single pause; the continuation can pause too, so production code checks `stop_reason` on every response and caps the number of continuations.